Which rules must your own certificates meet on a Claude Enterprise MCP tunnel? Two questions settle it. The certificate option in use, **Your own CA** or **Your own server certificate**, determines the option-specific rules for the certificate authority (CA), such as the permitted key type; these belong to the CA certificate requirements. Whether you issue the server certificate determines if a second set applies at all: the server certificate requirements.